**Where well positions, plate barcodes and sample IDs go in ASM**

A well position such as A1 becomes a `location identifier`, a plate barcode becomes a `well plate identifier`, and source or destination locations carry a prefix, as in the liquid handler example below. Together with the sample's ID, name and batch, these fields describe the sample being measured. For that reason the instrument-data-to-allotrope skill's Field Classification Guide, in the bio-research plugin of anthropics/knowledge-work-plugins, places all of them inside one nested Allotrope Simple Model (ASM) structure, the `sample document`.

```json
"sample document": {
  "source well location identifier": "1",
  "destination well location identifier": "2",
  "source well plate identifier": "96WP001",
  "destination well plate identifier": "96WP002"
}
```